**Two bucket settings to leave off for EFS on Amazon Bedrock**

Object Lock default retention is the first setting that an S3 bucket for Enterprise Frontier Safeguards (EFS) must not have. The second is a bucket policy that denies uploads lacking an encryption header. Either one makes deliveries to the bucket fail. AWS still accepts a bucket configured this way, so acceptance is no proof that the storage works. The restriction applies whether the platform serving Claude through Amazon Bedrock holds the bucket or the end customer holds it.